**The Constant Contact App for Claude: An Overview**

Constant Contact has an app in the Claude marketplace, listed at claude.com/marketplace/plugins/constant-contact under the tagline "Chat.Preview.Send." Its listing describes the purpose in one line: the app takes a user from an email idea to a polished campaign that is ready to send.

The work begins in conversation. A user describes the email they want, and the Constant Contact app does two things in response. It generates the HTML for that email, and it renders a live preview so that the user can look at the result.

A first draft is treated as a starting point. When the preview is not quite right, the user gives feedback in chat, makes edits and previews again. This cycle can repeat until the email is exactly what the user wants, so the first two words of the tagline, "Chat" and "Preview," describe a loop as much as a sequence.

The marketplace listing also names the app's tools, 14 in all. Three of them are `get_campaign_html_preview`, `check_campaign_schedule_readiness` and `public_render_subject_line_score`. The listing gives these tools by name only. Their names refer to an HTML preview of a campaign, a check of whether a campaign is ready to be scheduled, and a score for a subject line.